Splitting the monthly Claude Code bill evenly across headcount has caused complaints at a mobile-banking app studio, where two engineers use it all day and others barely touch it. The developer who maintains the budget sheet wants a real figure for each person.

The place to get it is the cost endpoint of the Usage and Cost Analytics API, which is in beta and is separate from the legacy Usage and Cost API. The query restricts results to the Claude Code product and groups them by `actor`, which gives the per-user breakdown:

```text
products[]=claude_code&group_by[]=actor
```

When the question is cost per API key, the grouping changes to `api_key_id`:

```text
products[]=claude_code&group_by[]=api_key_id
```